**Worked Example: Looking Into a Storefront Address with Akil**

Suppose a researcher wants to learn about a storefront building in New York City and has connected Akil — New York City, a Claude marketplace plugin for NYC public records, to Claude.

*Starting point.* The researcher knows only the address. An address is one of the keys that Akil's listing says it uses to help connect records. The others are tax-lot IDs, districts, and source-specific identifiers.

*The building.* All of the relevant tools carry the `akil_` prefix. For the property itself, the candidates include `akil_building_permits`, `akil_building_violations`, and `akil_building_violation_record`, along with `akil_acris_transactions` and `akil_brownfield_sites`.

*The business and its surroundings.* A second group of tools deals with businesses and boundaries. On the business side are `akil_business_licenses`, `akil_business_location_context`, and `akil_alcohol_proximity_summary`. On the boundary side are `akil_boundary_facts`, `akil_boundary_shape`, and `akil_boundary_activity_summary`.

*Reading the results.* Imagine that permit records come back but the search for violations returns nothing. The researcher cannot write that the building has no violations, because Akil's listing cautions that an absence of results does not prove an absence of records. A defensible note would say that the search returned no violation records. For the permits that did appear, the researcher follows the listing's advice and looks at source references, reporting periods, coverage, and result limits before drawing any conclusion.